A restaurant group has an agent on the Claude API that compares produce suppliers by calling price-lookup tools. It finishes with a long prose recap, and the developer's code searches that recap for the chosen supplier and the price.

For an agent, the tightest output shape is a tool the model calls to submit its final answer, where the tool's schema is the output. The developer can add a tool named, say, `submit_recommendation`, with fields for supplier, unit price and delivery day, and tell the agent to call it when it is done. The application reads the answer from that call's input.

Output tokens are written one at a time, so three fields finish sooner than a recap. A shape this tight can drop something buyers need, such as a warning about a minimum order. Validate it on the eval, the agent's quality test set, and add a field if one is missing.